# The OAuth callback in a Bring your own client entry

Claude Desktop on 3P reads the MCP servers that an administrator provides from the `managedMcpServers` key. When an entry signs people in with the organization's own OAuth client, the mode called Bring your own client, the identity provider (IdP) finishes a browser sign-in by redirecting back to the app. That return trip is the callback, and three settings under `oauth` shape it.

**Host.** `oauth.callbackHost` takes one of two values, `127.0.0.1` or `localhost`. Choosing `localhost` is correct only when the redirect URI registered at the IdP is written with that name.

**Port.** `oauth.callbackPort` is an integer. It exists for providers that insist on an exact match of the redirect port, and it should stay unset for all others. Entra accepts any port, so an Entra entry has no need for it.

**Referrer.** The app accepts a callback whose referrer is the host of the authorization URL. When the callback arrives from a different host, `oauth.additionalRedirectReferrerHosts` extends the accepted set. Its value is a single string of hostnames separated by spaces, not an array. An administrator doesn't have to guess the names: when the app rejects a callback because of its referrer, the app log names the host it rejected, and that hostname is the one to add.

What the sign-in asks for is controlled separately by `oauth.scope`, also a space-separated string. Left unset, the request uses the scopes that the MCP server advertises. Three situations make it mandatory: a Tenant ID is set (`oauth.tenantId`), Auto-connect is used (`oauth.autoConnect`), or no resource parameter is sent (`oauth.omitResource`).

This fragment suits a provider whose registered redirect URI names `localhost` and a fixed port:

```json
"oauth": {
  "clientId": "<client-id>",
  "authorizationServer": ["https://idp.example.com"],
  "callbackHost": "localhost",
  "callbackPort": 8765,
  "additionalRedirectReferrerHosts": "login.example.com sso.example.com"
}
```